**Say my team talked through a decision in some meeting ages ago and nobody remembers which one. I assume Circleback can look across all our past meetings, not only the latest?**

That's right. Circleback, the meeting intelligence platform built on Claude, has agentic search capabilities that help teams find specific information across their entire meeting history, according to Anthropic's case study. Search is paired with Circleback's meeting processing pipelines, which transform conversations into clear, actionable outcomes. The pipelines deal with turning what was said into outcomes, and the search deals with finding a particular detail later. When the case study was written, Circleback used Claude Haiku 3.5 and Claude Sonnet 4 throughout the platform.